Controlling who can call in and where calls can go in Zoom Phone relies on blocked lists, extension inbound block rules, outbound calling countries or regions (updated at account and user level), and outbound calling exception rules for users, sites and common areas. Other APIs customize outbound caller ID numbers, manage monitoring groups and phone roles, and update account and user policies. The partner-built Zoom plugin for Claude associates all of them with `phone:master`, the classic OAuth scope that views and manages all sub accounts' Zoom Phone information.